The network call check in the enterprise review checklist for Agent Skills is a search through both scripts and instructions for external URL fetches or network calls. The patterns to search for are:

```
http
requests.get
urllib
curl
fetch
```

A companion step, confirming redirect destinations, applies when the Skill references external URLs. The reviewer verifies that those URLs point to expected domains.